An application that rewrites its system prompt, changes its tools, or alters earlier messages in a conversation may work on Claude Opus 5.5 or Claude Sonnet 5.5 and then fail after an upgrade to the 5.6 version. Turning thinking off is a further risk on the path from Sonnet 5.5 to Sonnet 5.6. These are examples, not a full list. Before changing the model ID, go through the Claude Opus 5.6 migration checklist or the Claude Sonnet 5.6 migration checklist, whichever fits.